Context rot is the decline in a model's ability to recall information accurately as the number of tokens in its context window grows. It appears in long agent runs even when the whole run fits inside a 1M-token window, such as the one Claude Sonnet 4.6 and Claude Opus 4.6 provide. As the window fills, recall of deeply buried details degrades, although the content is technically still present.